`/tmp/earnings-preview/financials.csv` holds the quarterly line items collected by the `earnings-preview-single` skill of the S&P Global plugin (anthropics/financial-services repository). Claude is told to append to it immediately after each line item call returns. Values go in raw, exactly as returned, with no rounding or converting yet, and the `source` column gives the exact MCP function call and parameters.

```
ticker,period,line_item,value,source
D,Q4 2024,revenue,3941000000,get_financial_line_item_from_identifiers(identifier='D',line_item='revenue',period_type='quarterly')
```